# Deciding on `ui.domain` for an MCP App that uses supersession

MCP App widgets in Claude can elect their newest copy by exchanging keys over a `BroadcastChannel`, a pattern called supersession. The channel reaches only pages on the same origin, so the reach of the election depends on whether the app's UI resource sets `_meta.ui.domain`.

**You leave `ui.domain` unset.** This is the default. Claude builds the iframe origin from the conversation and the connector, which confines broadcasts to one conversation. A constant channel name such as `my-app-cart-supersede` therefore elects a winner within that conversation only.

**You set a fixed `ui.domain` and keep a constant channel name.** The origin can then be shared across conversations and tabs for your connector. Where that sharing happens, a widget in one conversation is able to supersede a widget in a different one.

**You need a fixed `ui.domain` and a separate election per conversation.** Claude won't hand you a conversation ID, since none appears in `hostContext` or in the tool-call arguments. Create a scope key on your server instead, for example a UUID minted once for each client connection. Return it in `structuredContent`, the typed JSON slot of the tool result, and have the widget append it to the channel name.

Channel scope is one of four matters that a production widget handles on top of the basic election. The other three are a server key that arrives late, caching the key across remounts, and the requests that a custom `postMessage` bridge would drop.